A 400 error that comes back while creating a Claude Managed Agents agent with an advisor, a stronger model for mid-turn consultation, can mean that the two models are not an eligible pair. Not every combination is accepted: the platform must allow the agent's own model together with the chosen advisor model, and that model must be permitted to act as an advisor. Under the `managed-agents-2026-04-01` beta, this check runs at save time instead of during a session, and the call that reports the failure is `agents.create`.